**Finding out which cloud providers process commercial customer data**

More than one cloud company handles the customer data that passes through Claude Enterprise, the Anthropic API and Anthropic's other commercial products. A customer who wants to know which providers are involved should consult the record that Anthropic keeps of them, called the Subprocessor list. For proactive updates about where Anthropic or these Subprocessors operate, the customer can also subscribe to the Trust Center News Feed.